`app.sendMessage` is the method that the picker and confirm widgets of the `build-mcp-app` skill (`mcp-server-dev` plugin) use to report the user's action back to the conversation. It is called on the widget's `App` instance from `@modelcontextprotocol/ext-apps`, with `role: "user"` and a `content` array holding one text item. The confirm dialog's Confirm button, for example, runs this call:

```javascript
app.sendMessage({ role: "user", content: [{ type: "text", text: "Confirmed." }] });
```